Hobby genealogists testing a family-history chat keep asking whether the assistant looked anything up or simply guessed. The developer has been pasting server logs into feedback emails to show the steps it took. The Chat SDK quickstart for Claude Managed Agents (beta) puts that information on screen. It is a research analyst in a browser chat built with Vercel's Chat SDK, and its reply streams into the chat while a live feed displays the agent's tool calls. Both views are possible because the managed session runs the agent loop server-side and streams events that the front end renders. The developer can start from `managed-agents/chat-sdk` in the `anthropics/claude-quickstarts` GitHub repository, where each conversation is one persistent session, and adapt the analyst to ancestry questions so that users watch tool activity beside the answer.